A woman who runs a small pottery studio has a phone full of short clips of glazing and kiln openings, plus dozens of photos of finished mugs. She has never learned video editing and wants something she can post.

Picsart Media Studio is built for this kind of job. It is a plugin listed in the Claude marketplace on claude.com, and it lets users create, edit, and render videos and images in Claude. Its tagline is "Turn your clips and photos into finished videos."

To start, she opens the listing at https://claude.com/marketplace/plugins/picsart-media-studio and selects "Add to Claude." She then describes the video she wants in plain language. According to the listing, the plugin turns that request into an editable scene made from her clips and photos, and she can refine the scene and render it again.